The message "Cowork requires hardware virtualization (KVM)" in the Claude desktop app on Linux means that hardware virtualization is not switched on in the computer's firmware settings, and turning it on there satisfies this requirement. The feature needs it because long-running agentic tasks on Linux execute in a virtual machine that the app hosts with QEMU and KVM. That feature is Cowork, and Linux support for the desktop app is in beta.